`AsyncExitStack`, imported from Python's `contextlib`, manages the lifetime of the server connection in the Python "Build an MCP client" tutorial for the Model Context Protocol (MCP Python SDK 2.4.0 or higher). The `MCPClient` class creates one in `__init__`, and `connect_to_server` enters the SDK's `Client` context through it. As a result, the connection stays open after `connect_to_server` returns, until the class's `cleanup` method closes it.

```python
from contextlib import AsyncExitStack

# in MCPClient.__init__
self.exit_stack = AsyncExitStack()

# in MCPClient.connect_to_server
self.client = await self.exit_stack.enter_async_context(
    Client(server_params, mode="auto")
)
```